Eleven tools become available to Claude through one marketplace listing that brings data from a Nutshell account into the chat. In alphabetical order, their names are:

- `fetch`
- `get_entity_custom_fields`
- `get_individual_entities`
- `get_user`
- `nutshell_events`
- `nutshell_leads_report`
- `nutshell_list_entity`
- `nutshell_list_entity_field_info`
- `nutshell_list_entity_from_saved_filter`
- `nutshell_saved_filter`
- `search`

The listing that supplies this set appears on the Claude marketplace under the name Nutshell CRM, where CRM means customer relationship management.